An organization owner compares the numbers in his data team's nightly export with what he sees in the admin portal in his browser. They disagree, and he asks which one is wrong.

The export uses the Claude for Government Analytics API (beta). For the same UTC days, its totals match the Analytics page's **Breakdown** tab, so that tab is the one to compare. The page's other totals can differ for these reasons:

- They show Anthropic-managed and self-managed seat tiers one kind at a time, while the API counts both together.
- Their input tokens leave out input written to or read from the prompt cache, as `uncached_input_tokens` does. The API's `total_tokens` includes it.
- They follow the browser's time zone and include the latest usage.

The **Credit burndown** chart also counts spend for all organizations on a shared billing account, apart from deactivated ones.